An engineering manager asks Luis how much the Claude Code cloud sessions now sitting untouched on company servers have spent. Luis has been copying numbers from two dashboards into a spreadsheet and matching rows by hand.

One Prometheus query replaces that. In a Claude Code self-hosted environment (public beta, Team and Enterprise plans), the runner that executes sessions reports `claude_code_self_hosted_runner_session_idle_seconds`, and Claude Code reports `claude_code_cost_usage_total`. The two join on `ccr_session_id`. Because the runner's metric doesn't carry that label, `label_replace` adds it, built from the runner's `session_id`:

```text
sum by (ccr_session_id) (claude_code_cost_usage_total)
and on (ccr_session_id)
label_replace(
  claude_code_self_hosted_runner_session_idle_seconds > 600,
  "ccr_session_id", "cse_$1", "session_id", "session_(.*)"
)
```

Luis gets one result for each session idle for over ten minutes.